A finance controller at a footwear company suspects that the sales forecast has been running too high for months. She would like to know how close it came to reality and whether the misses lean in one direction.

If the company plans in TrueGradient, the `truegradient-forecast-accuracy` skill addresses both questions. It is one of five skills in TrueGradient Planning Analysis, a plugin in the Claude plugin marketplace. The skill measures TrueGradient forecast accuracy, bias or error trend over past months, including whether the forecast systematically over-forecasts or under-forecasts.

Accuracy percentages are computed as 1 − WMAPE, where WMAPE is the error measure being subtracted, so a lower WMAPE means a higher accuracy figure. The listing says the plugin answers from final, approved TrueGradient data only, and it requires the TrueGradient connector from Claude's connector directory.